`ant beta:environments:work stop` is the CLI form of `POST /v1/environments/{environment_id}/work/{work_id}/stop` in self-hosted Claude Managed Agents (beta). The request asks the worker that is handling a given session to shut that session down. SDK equivalents are `client.beta.environments.work.stop()` for Python, TypeScript and Ruby, `client.Beta.Environments.Work.Stop()` for Go and C#, `client.beta().environments().work().stop()` for Java and Rust, and `$client->beta->environments->work->stop()` for PHP.